A reviewer may want to know whether Anthropic has only one type of SOC 2 credential or both. For commercial products, including the Anthropic API and Claude for Work, the answer is both, since Anthropic maintains SOC 2 Type I as well as SOC 2 Type II. Requests for copies of the compliance documentation go through Anthropic's Trust Portal.